**Using Gmail or Slack while speaking to Claude**

One connected tool on the Free plan, all of them on paid plans: that is the allowance for using connected services during a spoken conversation with Claude. A paid user who has connected both Gmail and Slack can reach both by voice, whereas a Free user gets a single tool. The feature that reaches these tools is Claude's voice mode, which gained the ability in a beta update on July 23, 2026.